Three lines is the limit for a comment on a non-public symbol in the Anthropic SDK for Rust; a longer one is reported in review, and so is any comment that merely repeats what the code says. Reviewers also look for manually maintained lists of names, variants or fields that duplicate generated code. Such a list is reported when leaving out a member would cause a bug and it has no tripwire test. REVIEW.md in anthropic-sdk-rust ranks these findings as "Important".